**Decision Guide: Responding to a Failed Zoom Authorization Check**

In a chain of Zoom API calls, the scopes and permissions needed may change from one step to the next. For that reason the Authorization Patterns reference in the Zoom plugin for Claude validates authorization before each step goes ahead. The questions below combine its validation flow with the responses of its example Express middleware, `requireScopes`, which checks a token against the scopes a route needs.

**Was an access token sent?** If not, the middleware returns 401 with error `unauthorized`.

**Is the token expired or revoked?** Step 1 of the flow offers a choice for an expired token: refresh it or re-authenticate. A revoked token calls for re-authentication. In the middleware, a token lookup that fails with a 401 yields a 401 with error `invalid_token`, described as invalid or expired.

**Does the token have the scopes for this operation?** Step 2 says to return 403 and list the required scopes when it does not. The middleware's version looks like this:

```javascript
return res.status(403).json({
  error: 'insufficient_scope',
  message: 'Token missing required scopes',
  required_scopes: requiredScopes,
  missing_scopes: missingScopes,
  your_scopes: tokenScopes
});
```

**May this user touch this resource?** Step 3 checks whether the user has access to it and is an admin, owner or member.

**Did Zoom refuse the call?** Step 4 makes the Zoom API call and handles API-level authorization errors.

**Did something else go wrong in the middleware?** Any error other than a 401 from the lookup is forwarded with `next(error)`.